Yuki builds a transcript viewer, wants a time label beside each reply, and plans to sort the whole list by that time as well.

The label is a good use of the `timestamp` field on the TypeScript Agent SDK's `SDKAssistantMessage`, but the sort is not. The field holds the ISO 8601 time when the message's content finished generating on the process that produced it. Because the value comes from that machine's clock, use it for display only and don't order messages by it. It is optional, so fall back to the time you received the message when it is absent.

```typescript
if (message.type === "assistant") {
  const label = message.timestamp ?? new Date().toISOString();
  console.log(label);
}
```

Yuki should also expect that one API turn can produce several assistant messages sharing a `message.id`, each with its own `timestamp`.